Other people's sessions can end up running on your machine, with your access to it, when a Claude Code self-hosted runner isn't restricted to an account. For that reason, a deployment that is meant to serve sessions started by others should be hardened first. This applies to self-hosted environments, the Team and Enterprise public beta that runs Claude Code cloud sessions on infrastructure your organization operates. A runner is unrestricted in this way whenever `claude self-hosted-runner` is started without `--lock-to-account`, the flag that takes your claude.ai email address.